**Where the trend charts and round diffs come from**

After several rounds of tuning a Claude app with `/claude-api hillclimb` in the claude-api skill, a developer may want to see the score trend as a chart, read what round 3 changed, and place two transcripts next to each other. One self-contained HTML file in `.claude/hillclimb/<flow>/` offers all of this, together with an exec-summary table. That file is `report.html`, as written by the full report viewer, `build-report.mjs`.